# Calling the Messages API from a Rust MCP Client

The Rust version of the Model Context Protocol (MCP) tutorial "Build an MCP client" builds a chatbot that connects to an MCP server and lets Claude use that server's tools. Its requests to Claude go through a helper named `request_model`, a method inside the `impl MCPClient` block alongside `chat_loop` and `cleanup`. That block closes after `cleanup`. The functions `main` and `convert_tools(tools: &[McpTool]) -> Vec<ToolDefinition>` sit outside it.

Each time it runs, `request_model` fetches `ANTHROPIC_API_KEY` from the environment, builds a request, and POSTs the conversation history as JSON to Anthropic's `/v1/messages` endpoint. Two headers accompany the body: `x-api-key` and `anthropic-version`.

```rust
let request = MessagesRequest {
    model: MODEL_ANTHROPIC,
    max_tokens: MAX_TOKENS,
    messages,
    tools: &self.tools,
};

let response = self
    .http
    .post(format!("{}/v1/messages", base_url.trim_end_matches('/')))
    .header("x-api-key", api_key)
    .header("anthropic-version", ANTHROPIC_VERSION)
    .json(&request)
    .send()
    .await
    .context("Anthropic request failed")?;
```

The `.context("Anthropic request failed")?` at the end of the chain labels a failure to send. The `tools` field carries the MCP server's tools, and it is filled on every request rather than only the first, so that Claude can keep calling tools from one turn to the next.

After a successful response, the body text is deserialized and the reply's content blocks are handed back to the caller without modification:

```rust
let parsed: MessagesResponse =
    serde_json::from_str(&body).context("Unable to parse the Anthropic response")?;
Ok(parsed.content)
```